**Adding Claude Opus 5.6 to an account that already retains data**

Suppose a team turned on retention earlier so that it could call Claude Fable on Amazon Bedrock, and it now starts sending requests to Claude Opus 5.6. The prompts and responses of the new model are retained too. The cause is Bedrock's data retention setting, which covers the whole AWS account in every region where it has been set. Individual projects can additionally have a retention setting of their own.